**Keeping non-default sampling on the Claude API**

An application that gets more consistent output from Claude Sonnet 4.6 by sending a `temperature` below the default of 1.0 faces a choice when migrating to Claude API version `2026-10-21`. It can drop the parameter and accept default sampling, or it can keep that particular request on API version `2023-06-01`. The newer version offers no substitute setting. The same choice applies to other models that accept non-default sampling values, and to requests depending on a non-default `top_p` or `top_k`.